Loading data, cleaning it, producing visualizations and working through machine learning (ML) workflows are four kinds of data science work that one plugin in the Claude marketplace addresses. According to its marketplace listing, that plugin supplies multiple data science tools spanning those four areas. Its name is Stats Compass, and its page is at https://claude.com/marketplace/plugins/stats-compass.